Sending a message from Claude through the LGM sales outreach platform is handled by one tool for LinkedIn, `send_linkedin_message`, and one for email, `send_email_message`. Changing a conversation's state is handled by `snooze_conversation` and `archive_conversation`, along with their counterparts `unsnooze_conversation` and `unarchive_conversation`. These six tools are part of the La Growth Machine extension in the Claude marketplace.